An agent that depends on custom tools can't get them from the pods that Anthropic's Kubernetes chart starts for self-hosted Claude Managed Agents (beta). Memory stores are different: they are supported in those pods, with the default sync settings. The worker inside each pod is the `ant` CLI worker, and the Helm chart that creates the pods is `cma-sandboxes`.